Suppose an agent in Claude Managed Agents (beta) should use Alice's Slack OAuth tokens at `https://mcp.slack.com/mcp`. Her access token, its expiry and the refresh settings all belong in one `auth` object whose type is `mcp_oauth`:

```python
auth = {
    "type": "mcp_oauth",
    "mcp_server_url": "https://mcp.slack.com/mcp",
    "access_token": "xoxp-...",
    "expires_at": "2099-12-31T23:59:59Z",
    "refresh": {
        "token_endpoint": "https://slack.com/api/oauth.v2.user.access",
        "client_id": "1234567890.0987654321",
        "scope": "channels:read chat:write",
        "refresh_token": "xoxe-1-...",
        "token_endpoint_auth": {
            "type": "client_secret_post",
            "client_secret": "abc123...",
        },
    },
}

credential = client.beta.vaults.credentials.create(
    vault_id=vault.id,
    display_name="Alice's Slack",
    auth=auth,
)
```

Here `vault` is her previously created vault, and the Python SDK method that stores the tokens in it is `client.beta.vaults.credentials.create`.